**Left out a response and need to revise what you sent?**

With async tools, leaving a response out of the conversation means changing the `user` message you sent most recently. If the conversation is stored through the beta `thread` field of the Claude Messages API, no continue request can make that change, since the stored messages are append-only. Update the message in the history your application keeps and send all of it with `"thread": {"type": "create"}`, which replays it in a new message thread.